Some months after his Model Context Protocol (MCP) working group got going, Anders needs to update its official description: the leadership has changed and the scope paragraph is out of date. His plan is to overwrite the old wording and treat it as a quick text fix.

Leadership and scope are part of what an MCP group charter records, so this is a change to the charter, and later changes have a defined path. They follow the "Amending or retiring a group" process, and they add a row to the charter's Changelog.

Anders edits `docs/community/working-groups/<name>.mdx` in the `modelcontextprotocol/modelcontextprotocol` repository, adds the Changelog row in that charter, and takes the change through "Amending or retiring a group". The same applies to an interest group's charter under `docs/community/interest-groups/`.